**Review comments on a release checklist for a Claude plugin**

A teammate proposed this checklist for shipping a Claude plugin, the package that brings the team's workflow into Claude:

```text
1. Push the plugin to the repository so it can be tried
2. Run: claude plugin validate
3. Run after every saved edit: claude plugin eval
4. Apply to Anthropic's partner program
5. Submit to the directory and announce the listing immediately
```

**Item 1.** Pushing isn't required for a trial. `claude --plugin-dir` starts Claude Code, Anthropic's command-line coding tool, with the plugin loaded from a local folder, so its skills and commands can be tried before it reaches a repository.

**Item 2.** Move this ahead of the push. `claude plugin validate` checks the manifest and component files, and it is meant to run before you push.

**Item 3.** `claude plugin eval` runs the eval cases we write and compares Claude's results with the plugin and without it. Each run makes a real model call that counts against plan usage or the API bill, so running it after every saved edit spends usage each time. We also need a step for writing the cases.

**Item 4.** Delete this. No partner program application precedes a submission.

**Item 5.** Anthropic checks each submission before listing it in the directory at claude.ai/directory. Hold the announcement until the listing exists.

Suggested revision:

```text
1. Try locally with claude --plugin-dir
2. Write eval cases, then run claude plugin eval
3. Run claude plugin validate
4. Push, then submit to the directory
5. Announce once listed
```